A graduate student alternates all afternoon between quick renames and hard debugging in Claude Code. Typing a slash command each time she wanted Claude to work harder or lighter kept breaking her rhythm.

A keyboard shortcut for effort arrived in Claude Code 2.1.354 on December 21, 2026: Shift+Up and Shift+Down set the effort level. Apple Terminal uses a different sequence, Ctrl+X followed by `=` or `-`. She works in Apple Terminal, so that is the one she learns.

The shortcut had limits at release. On cloud providers it worked for the newest models only. It was not available on the Claude apps gateway, nor on the Claude API with telemetry turned off. A lab partner of hers who signs in through a Claude apps gateway therefore doesn't get the keys, and the shortcut doing nothing there is expected.